One helper function in a public library's reading-recommendation bot handles summaries, and another handles normal replies. The Python developer added the beta opt-in to the first and wonders whether the second needs it once the history starts with a summary.

It does. Keep-tail compaction on the Claude API, a beta that summarizes older turns and keeps recent ones verbatim, involves two requests: the one that compacts the older turns and the one that continues after the returned block. Both carry the header `compact-2026-09-04`, which the Python SDK takes through `betas`:

```python
summary = client.beta.messages.create(
    model="claude-opus-5-6",
    max_tokens=16000,
    betas=["compact-2026-09-04"],
    messages=older,
    compaction={"type": "summarize"},
)
if summary.stop_reason == "compaction":
    history = [{"role": "assistant", "content": summary.content}, *recent]

history.append({"role": "user", "content": question})
response = client.beta.messages.create(
    model="claude-opus-5-6",
    max_tokens=8192,
    betas=["compact-2026-09-04"],
    messages=history,
)
```

`older` and `recent` are the two sides of the bot's cut in its history.